**Anthropic Java SDK 3.4.0**

Version 3.4.0 of the Anthropic Java SDK, released on 2026-11-02, added generally available (GA) methods for analytics, spend limits and RBAC (role-based access control). It introduced two session error types, `tool_use_limit_reached_error` and `compaction_limit_reached_error`. External Keys and Workspaces each gained `user_profile_id` in this version as well.